Claude.ai and Claude Code are the two ways to debug with Claude that Anthropic presents in its October 2025 article "Fix software bugs faster with Claude." Claude.ai is described as a free web interface that works from any browser, desktop or mobile. Developers paste stack traces into it and describe bugs, and they get quick analysis with specific hypotheses and investigation paths. Claude Code is described as a command line tool for agentic coding.